**Enumerating every batch for a status dashboard**

*Building a small page in Ruby that shows our Claude API Message Batches. Is there a call to enumerate them, and do I write the pagination loop myself?*

Use `client.messages.batches.list` and chain `auto_paging_each` onto it, which walks through the pages for you:

```ruby
client.messages.batches.list.auto_paging_each do |batch|
  done = batch.processing_status == :ended
  puts "#{batch.id} ended=#{done}"
end
```

When your dashboard checks status, remember that the Ruby SDK gives statuses as Symbols. Compare with `:ended`, because the string `"ended"` never matches. An ID from the list is what you'd pass to `retrieve`, `cancel` or `results_streaming` for a particular batch.